How little can a developer write to give a Claude Managed Agents agent its built-in tools? One field is enough: an object in the `tools` array whose `type` names the toolset. Anything further is optional. Settings meant for the whole set go in `default_config`, and exceptions for particular tools go in `configs`. A team that wants a shared baseline with one or two tools handled differently uses both optional fields together. The required `type` value that identifies this toolset is `"agent_toolset_20260401"`.